**`gcloud auth application-default print-access-token` as a helper script**

`gcloud auth application-default print-access-token` prints a Google access token, so it can serve as the body of a helper script, the executable that supplies credentials to Claude Desktop on 3P. On macOS or Linux, this script works with Claude Models on Google Cloud (Anthropic managed), the Claude API operated by Anthropic and billed through Google Cloud, for a user already signed in with the gcloud CLI:

```bash
#!/bin/bash
exec gcloud auth application-default print-access-token
```

The resulting token carries all of the user's Google Cloud permissions. Don't use the script if your users run Code sessions over SSH.